A developer is wiring a team chat bot to a review agent. When a colleague types "Review the auth module", the bot must pass those words to a run that was created a moment ago, and he can't find where the text goes.

Input reaches a Claude Managed Agents session (one run of an agent) as events. A chat instruction is an event of type `user.message`, whose `content` is an array of blocks. The TypeScript SDK sends it with `client.beta.sessions.events.send`, in the beta namespace, which takes the session ID first and an object with an `events` array second:

```typescript
await client.beta.sessions.events.send(session.id, {
  events: [
    {
      type: "user.message",
      content: [{ type: "text", text: "Review the auth module" }],
    },
  ],
});
```

To relay the answer, the bot opens `client.beta.sessions.events.stream(session.id)` before this call, because the stream delivers only events that occur after it opens.